Your key's audit log starts showing calls from Anthropic once a customer-managed key attached to an Enterprise Frontier Safeguards workspace takes effect. EFS is in beta on Claude Platform, and the key is one you create in your own key management service. The log doesn't contain one call for each request. On a workspace that already serves traffic, the key can take up to a day to take effect after you save.